**How many tools does the Docusign plugin for Claude have, and what do they cover?**

The Docusign plugin's listing in the Claude marketplace names 24 tools. Going by their names, they cover users and accounts, envelopes, templates, recipients, reminders, agreements and workflows. One example from each area shows the spread: `getUser` and `getAccount` for users and accounts, `createEnvelope` for envelopes, `getTemplates` for templates, `listRecipients` for recipients, `sendReminder` for reminders, `getAllAgreements` for agreements and `triggerWorkflow` for workflows. Envelope and template tools form the largest group with nine. Users and accounts, agreements, and workflows have four tools each, and recipients and reminders together have three.